**Are there particular words I should delete from a UGC image-edit prompt before sending it to `nano-banana-2`?**

There are four that the QuickDesign skill names in its pre-submission quality check: "photo-realistic", "high-resolution", "professional" and "studio quality". The skill tells Claude to re-read the prompt before submitting it and strip any of these, because it says they trigger regeneration, where `nano-banana-2` renders a new image instead of modifying the creator's selfie. The skill adds that on regeneration the model tends to raise perceived sharpness, add studio lighting and smooth skin. To hold the original look, it suggests wording like this, with `@Image1` as the selfie:

```
Match the lighting, grain, and casual phone-selfie quality of @Image1 exactly
```